# The Unit-Economics Skill: An Overview

The unit-economics skill belongs to the private-equity vertical plugin in Anthropic's GitHub repository anthropics/financial-services. It analyzes the unit economics of private equity targets, covering cohorts of annual recurring revenue (ARR), the ratio of customer lifetime value to customer acquisition cost (LTV/CAC), net retention, payback periods, revenue quality and the margin waterfall. The skill's description calls it essential for software/SaaS, recurring revenue and subscription businesses. It triggers on the phrases "unit economics", "cohort analysis", "ARR analysis", "LTV CAC", "net retention", "revenue quality" or "customer economics".

Work proceeds in five steps: identify the business model, compute core metrics, benchmark them, synthesize a revenue quality score, and produce the output.

The first step shapes the others, because the skill has Claude tailor the analysis to the way the target earns revenue. A SaaS or subscription company is examined through ARR, net retention and cohorts. Recurring services businesses are examined through contract value, renewal rates and upsell. For transaction or usage-based companies, the measures are revenue per transaction, volume trends and take rate, and the skill says that usage-based models call for attention to consumption trends and expansion patterns rather than traditional ARR metrics. Hybrids are broken down by revenue stream.

At the fifth step, the skill specifies three deliverables. The first is an Excel workbook holding the ARR bridge, the cohort matrix and a unit economics dashboard. The second is a summary slide with key metrics and benchmarks. The third sets out red flags and areas for further diligence. According to the repository's README, outputs of this kind are draft analyst work product for review by a qualified professional, and nothing in the repository constitutes investment, legal, tax or accounting advice.